A junior advisor inherits a client whose earlier meetings never made it into the firm's meeting-recording tool, and she asks where the prep will get its history. The `/pre-meeting` skill in Anthropic's Claude for Financial Advisors plugin sets an order of precedence for meeting notes.

First come the AI results and summaries from the meeting-intelligence tool (for example Zocks). The raw transcript is used only when the client's verbatim words are needed, such as a direct quote, and is not the default source. If the tool isn't connected, or is connected but returns no contact or meetings for the household, Claude falls back to whatever the CRM has logged from prior meetings. The skill calls the empty result, her situation, the common case. A manual paste or upload comes last, only if neither system is available.